`Anthropic::Client.new` gives each new client in the Anthropic Ruby SDK an HTTP connection pool of its own, sized 99 by default. For that reason the recommendation in most settings is to create the client a single time per application.

```ruby
anthropic = Anthropic::Client.new
```

Once every connection in the pool is checked out, additional Claude API requests wait for one to become available. That queue time is counted against the request timeout.